**`tunnels.certificates.retrieve` and `tunnels.certificates.archive` (Anthropic TypeScript SDK, beta)**

`client.beta.tunnels.certificates.retrieve` sends GET /v1/tunnels/{tunnel_id}/certificates/{certificate_id}, and `client.beta.tunnels.certificates.archive` sends POST /v1/tunnels/{tunnel_id}/certificates/{certificate_id}/archive. Each beta method returns a `BetaTunnelCertificate`. Although the tunnel ID appears first in both URL paths, the first argument of both methods is the certificate ID, and a request parameters object (`{ ...params }`) comes after it.

```ts
client.beta.tunnels.certificates.retrieve(certificateID, { ...params }) // -> BetaTunnelCertificate
client.beta.tunnels.certificates.archive(certificateID, { ...params }) // -> BetaTunnelCertificate
```